# Runbook: Shipping an Update to a Repository Skill

Use this procedure when a skill under `.claude/skills/<skill-name>/` changes in a repository that Claude Managed Agents (beta) cloud-sandbox sessions mount as a `github_repository` resource.

1. **Review the skill's name and description.** At session start the agent is shown each discovered skill's name, description and sandbox path. It opens `SKILL.md`, plus any scripts or resources shipped with it, when a task matches. Write the file in the same format as an uploaded custom skill.

2. **Read everything in `.claude/skills/`, not only your edit.** If the repository accepts external contributions, audit the directory before it is mounted. The platform loads skill content with no review of its own, and session tools such as `bash` and `web_fetch` let the agent act on instructions that someone slipped in.

3. **Confirm which state the session will check out.** The `checkout` branch or commit on the resource selects the version of `.claude/skills` that loads. With no `checkout`, the default branch is used. An update merged to the default branch won't reach sessions whose `checkout` names an older commit, and an update on a feature branch won't reach sessions that use the default branch.

4. **Start a new session.** The scan happens once, at session start. A session that is already running keeps the skills it began with, however many commits you push.

5. **Skip the workaround of adding a repository.** Attaching another repository to a running session triggers no scan, so its skills aren't loaded that way.

6. **Verify.** In the new session, give the agent a task that matches the skill's description and check that the result follows the updated instructions.